Typing "check the database status for my app" or "deploy my Lovable project" into Claude Code can get the job done without any slash command. Ordinary requests like these are picked up by tools that connect to Lovable's AI-powered app builder. Those tools come from the Lovable plugin, whose listing on claude.com presents asking naturally as an alternative to commands such as `/lovable:db`.